Recovering from 401 responses during interactive Claude Admin API work takes at most two rounds, because tokens from an `ant` CLI admin sign-in last only a short time. Round one is the `export` line alone. Round two, needed only if requests are still rejected, is a fresh sign-in followed by that line. Repeat whichever login you used before; the example shows the `--admin` form.

```bash
ant auth login --profile admin --admin
export ANTHROPIC_AUTH_TOKEN=$(ant auth print-credentials \
  --profile admin --access-token)
```

The value being renewed is the `org:admin` token in `ANTHROPIC_AUTH_TOKEN`.